**New to plugins here. If I just say "transcribe this video", is that one of the phrases the YouTube Transcriber plugin responds to?**

It is. The YouTube Transcriber plugin, listed in the Claude marketplace, contains a skill called youtube-transcriber, and that skill's description lists the phrases that trigger it. "transcribe this video" appears among those trigger phrases, and it is the first one given in the list. The skill it triggers transcribes YouTube videos and playlists by extracting auto-generated captions directly from the browser, which its description says requires no API key and no external service.